**Is there a callback API for Claude Managed Agents events in Python, something like `on_event`, or do I iterate over something?**

You iterate. In the Python SDK, a Managed Agents session's events come over SSE (server-sent events) from `client.beta.sessions.events.stream()`. Enter it as a context manager and loop over the stream object:

```python
with client.beta.sessions.events.stream(
    session_id=session.id,
) as stream:
    for event in stream:
        print(event.type)
```

Here `client` is an `anthropic.Anthropic()` instance and `session` is a session you already created. Each event has a `type`, such as `agent.message` or `session.status_idle`, which you branch on. A stream delivers only events that occur after it opens, so open it before sending your message. It can also fail or end early, so reconnect until you read the status that ends the turn.